`configs` is an option on a driver for the beta browser toolset in the Anthropic Python and TypeScript SDKs. It holds per-member settings, where a member is one browser operation such as `navigate` or `read_console`, and it turns individual members on or off. Include only the members you are changing. This Python line, where `MyBrowser` is your driver class, changes a single member:

```python
browser = MyBrowser(backend, configs={"navigate": {"enabled": False}})
```